An identity engineer at a manufacturer wants employees to reach Vertex from Claude Desktop with the company's own identity provider (IdP). The Workforce Identity keys cover this. Claude Desktop v1.10628.0 (2026-06-02) added three of them, named here in their MDM form for plist or registry deployment:

- `inferenceVertexWorkforceAudience` is a string for the audience.
- `inferenceVertexWorkforceUserProject` is a string for the billing project.
- `inferenceVertexWorkforceOidc` is an object that describes the OIDC IdP.

In JSON, for a local file or bootstrap remote configuration, they map to `audience`, `userProject` and `oidc` under `inference.credential`. `redirectPort` is an integer, and the other OIDC fields shown are strings.

```json
{
  "inference": {
    "credential": {
      "audience": "<string>",
      "userProject": "<string>",
      "oidc": {
        "issuer": "<string>",
        "authorizationUrl": "<string>",
        "tokenUrl": "<string>",
        "clientId": "<string>",
        "scopes": "<string>",
        "redirectPort": "<integer>"
      }
    }
  }
}
```

A later release, v1.17377.1 (2026-06-30), added the boolean subfield `omitOfflineAccess`, which omits `offline_access` from the OIDC scope request.